`budget_tokens` is not something a developer can set in Managed Agents on Claude Platform. The parameter belongs to extended thinking, which gives Claude a token budget to reason against before answering, and setting that budget is possible only on the Messages API. For an agent in Managed Agents, the way to steer the depth of thinking is effort, which is set on the agent's model. Extended thinking is listed as not available there, so effort is the control to use in its place.